# Decision Guide: Local Session and Code Artifact Endpoints in the Claude Compliance API

Each question below leads to one endpoint of the Claude Compliance API. The first two concern local sessions, identified by `local_session_id`, and the rest concern Code Artifacts, identified by `artifact_id`.

**Do you want one local session?** Call `GET /v1/compliance/apps/sessions/local/{local_session_id}`, which retrieves that single session.

**Do you want what was said in that local session?** Its transcript comes from `GET /v1/compliance/apps/sessions/local/{local_session_id}/messages`. The default order puts the oldest messages first.

**Do you want to see which Artifacts exist?** List Code Artifacts, at `GET /v1/compliance/apps/code/artifacts`, covers the Artifacts that belong to organizations under the parent organization.

**Do you want an Artifact's present contents?** Use `GET /v1/compliance/apps/code/artifacts/{artifact_id}/content`. The current content arrives as a chunked stream in the response body, without a `Content-Length` header.

**Do you want the Artifact removed?** Send the following request:

```
DELETE /v1/compliance/apps/code/artifacts/{artifact_id}
```

This is the only destructive call on the list. It permanently deletes the Code Artifact together with every one of its versions, and the operation cannot be undone. If you also want a copy of the current content, download it before sending the delete request.

A 200 response to the delete request has a limited meaning. It confirms that the deletion is initiated and that the Artifact is claimed. Removal of the content itself completes asynchronously, so the 200 status does not indicate that removal has finished.